Optiver, the global trading firm, needed about four weeks to build the session-management component for one exchange connection before it had coding agents. That component handles login, heartbeats, message sequencing and error recovery. The time went to reading the protocol, building, testing, expert review and exchange certification. David Gross, Head of Options Technology at Optiver, said: "Most of it felt like work we'd done before, but never quite identically, so the repetition never fully collapsed into reuse."